Greyed-out menus stop a developer at a pottery class booking site who wants to limit where the team's Claude calls can be processed. She wonders whether she opened the wrong page.

The right place in the Claude Console is the Data residency page at `platform.claude.com/data-controls/residency`. If the **Data controls** page opens instead, its **Data residency** section holds the settings. To restrict inference geo, meaning where model inference runs:

1. Select the workspace in the dropdown beside the **Data residency** heading.
2. Under **Inference geo**, pick the permitted geos in **Allowed** and the fallback geo in **Default**.
3. Click **Save**, then **Confirm**.

Disabled or missing menus can mean that her role doesn't allow the change, and an organization admin can make it for her. On Claude Models on Google Cloud (Anthropic managed), both settings are read-only.